Halfway through a podcast-scripting session, a feature flag flips and the backend starts adding one more beta name to its requests. The next call fails with a 400 error and the code `thread_fingerprint_mismatch`.

The session is a message thread, the Claude API beta (`message-threads-2026-08-12`) that continues a server-held conversation. Some fields are fixed: every request of the thread must send them with the values used on the create request. They are `model`, `tool_choice`, `thinking`, `mcp_servers` (apart from each server's authorization token), `context_management`, `output_config`, the `skills` in `container`, the top-level `cache_control`, and the set of betas in the `anthropic-beta` header.

The flag changed that last item. The error message names whichever fields differ, which makes the cause easy to locate. The backend should read its flags once when the thread is created and reuse those values, or start a new thread when a value has to change.